The clinical-note-extract skill in Anthropic's anthropics/healthcare repository offers to write its records and report to this directory:

```
~/.claude/data/healthcare/clinical-note-extract/<run-id>/
```

The directory is local working state, not an archive. Extracted records carry whatever PHI (protected health information) was in the original notes, so the skill tells Claude not to copy the directory to shared drives or external systems without the user's explicit instruction. Claude is also to tell the user it can be deleted once they have what they need.